**Q: I'm a Primary Owner, not an engineer. The platform team asked me for "a new tunnel token." Where do I click, and how do I get it to them?**

A: They mean a connect token for your Claude Enterprise MCP tunnel, and an Owner or Primary Owner creates it. In claude.ai, go to **Organization settings > Tunnels** (https://claude.ai/admin-settings/tunnels), open the tunnel's page, and create a token under **Connect tokens**. No two tokens share a name, so put the date in it. The value is displayed only once; send it to the team through your secrets manager. Leave the old token active for now, because revoking it disconnects any install still using it. If the page has no **Connect tokens** section, it's a research preview tunnel, so read the upgrade guidance first.